`old_str` is the input that holds the text to be replaced in a `str_replace` command of the Claude API's text editor tool (`str_replace_based_edit_tool`). When that text occurs at several locations in the file, the application should answer with a `tool_result` block marked `"is_error": true`. The example message gives the number of matches and asks for more context.

```json
{
  "type": "tool_result",
  "tool_use_id": "toolu_01A09q90qw90lq917835lq9",
  "content": "Error: Found 3 matches for replacement text. Please provide more context to make a unique match.",
  "is_error": true
}
```